**Q: Want all the Managed Agents built-ins on, web search and fetch off, server deciding on each call. Config?**

Turn everything on in `default_config` of the prebuilt toolset, `agent_toolset_20260401`, set its permission policy to `auto`, and disable the two web tools in `configs`:

```json
{
  "tools": [
    {
      "type": "agent_toolset_20260401",
      "default_config": { "enabled": true, "permission_policy": { "type": "auto" } },
      "configs": [
        { "name": "web_fetch", "enabled": false },
        { "name": "web_search", "enabled": false }
      ]
    }
  ]
}
```

The Claude Managed Agents agent keeps `bash`, `read`, `write`, `edit`, `glob` and `grep`. With `auto`, the server evaluates each call and runs it, denies it, or pauses for your approval. The two `configs` entries matter because a bare toolset entry enables all eight tools.